Labeling a Claude API Workspace with custom metadata, such as `"env": "prod"` for its environment or `"team": "platform"` for its team, is done with string key-value pairs that the caller defines. A key that starts with `anthropic` is not allowed. These pairs go in the `tags` field of an Update Workspace request, sent to `POST /v1/organizations/workspaces/{workspace_id}`. The field is optional and may be null.